**End-to-end snippet: upload, then ask. Claude Python SDK.**

*Just want something I can paste.*

Upload the PDF through the Files API, then pass the returned `id` as `file_id` in a `document` block, with your question in a text block after it:

```python
import anthropic

client = anthropic.Anthropic()

with open("/path/to/document.pdf", "rb") as f:
    file_upload = client.files.upload(file=("document.pdf", f, "application/pdf"))

message = client.messages.create(
    model="claude-opus-5-6",
    max_tokens=1024,
    messages=[{
        "role": "user",
        "content": [
            {"type": "document", "source": {"type": "file", "file_id": file_upload.id}},
            {"type": "text", "text": "List the action items in this document."},
        ],
    }],
)
print(message.content)
```

The source type is `"file"`. This source kind depends on your platform: Amazon Bedrock and Claude Models on Google Cloud (Google managed) take base64 sources only, and Microsoft Foundry requires a Hosted on Anthropic deployment for `file_id` sources.